A Claude API conversation that waits on a human will sometimes outlast the default 5-minute prompt cache. Count the gaps between one request and the next. If roughly 1 in 20 or more land between 5 minutes and an hour and few go past an hour, the any-model recommendation is the 1-hour cache duration. Check the model first: guidance specific to Claude Fable 5.2, Claude Fable 5.1, Claude Opus 5.5 and Claude Sonnet 5.5 overrides this, because refreshing the shorter cache with extra keep-alive requests can be cheaper there.